Content Credentials, in the signed C2PA format, accompany some of the media that the Files API returns on the Claude API. Three conditions apply: the file is a supported image, video, or audio file; Claude produced it with the code execution tool, which includes files created by skills; and you download it through the Files API. A plot in a supported image format that Claude renders during code execution is a typical case.